**A colleague's PR has `Amount = "500"` and I panicked about a $500 agent run. Did I misread it?** It's the `Budget` on a Claude Managed Agents session in our C# service.

You did: that value is $5. In Managed Agents (beta), a budget's `MaxListCost` has two fields in C#, `Amount` and `Currency`. `Amount` is a string, written in quotes, that counts cents.

```csharp
// $5
Budget = new() { MaxListCost = new() { Amount = "500", Currency = "USD" } },

// $25.00
Budget = new() { MaxListCost = new() { Amount = "2500", Currency = "USD" } },
```

Check the PR against the figure that your colleague meant: if the goal was $25.00, the string should be "2500". The `Budget` property is part of `client.Beta.Sessions.Create`, and a budget can't be added once the session exists.